**I noticed `cache_control` at the top level of the count_tokens body, not attached to any block. What does it do up there?**

It places the marker for you. On the Claude API's `POST /v1/messages/count_tokens` endpoint, the top-level `cache_control` parameter automatically applies a cache_control marker to the last cacheable block in the request. You don't pick the block: of all the blocks that can be cached, the final one receives the marker.

The parameter is optional. Its value is either a CacheControlEphemeral object or null, and it sits beside `messages` and `model` in the request body.